Setting the retention mode to `none` once doesn't cover both Amazon Bedrock endpoints. When you prepare an AWS account that has zero data retention (ZDR) to carry eligible end customers' traffic, the change takes one action per endpoint: an AWS CLI command for one, and a request from AWS's data retention guide for the other. The reason is that the setting is held separately by `bedrock-runtime`, which takes the CLI command, and `bedrock-mantle`, which takes the request.